**`client.beta.environments.create`**

`client.beta.environments.create` in the Anthropic Python SDK creates a Claude Managed Agents environment, the container template that sessions run in. It takes a `name` and a `config`. Within the config, `"type": "cloud"` selects Anthropic's hosted sandbox, and a `networking` type of `limited` blocks arbitrary outbound traffic. That locked-down combination suits a task that needs no network access at all.

```python
from anthropic import Anthropic

client = Anthropic()

env = client.beta.environments.create(
    name="cookbook-iterate-env",
    config={"type": "cloud", "networking": {"type": "limited"}},
)
```